**When a Claude conversation goes off track**

A conversation with Claude can drift away from what you set out to do. One response is to keep sending messages that steer it back. The other is to leave that thread, write a clearer prompt and begin again, which sometimes takes less time than redirecting. Effective users recognize the moment for that second choice, known as starting fresh with a new chat.